**Q: Any e-commerce example of Claude running on Vertex AI?**

A: One is Sidekick, an AI-enabled commerce assistant. Andrew McNamara, a Director of Applied AI quoted on Anthropic's Claude on Google Cloud page, said: "The combination of Claude and Vertex AI helps us empower millions of merchants with our AI-enabled commerce assistant, Sidekick." Vertex AI is the Google Cloud platform on which Claude runs in this case. McNamara also relayed feedback from users, saying that a lot of the merchants his company has talked to say Sidekick "feels like a lifeline for small businesses" and helps them "come out on top."